**Which edits to generated files tend to conflict**

For conflict risk in the Anthropic SDK for TypeScript, "what matters is where the lines go, not how many there are," as its CLAUDE.md puts it. A big addition of your own, whether a file, a method or a block inside a method body, usually causes no trouble. Rewriting generator-written lines, like request building or method parameters, will probably clash at the next spec change. Should a conflict with a codegen push arise, code that the generator deleted stays deleted. Hand edits persist at all because fresh generator output is merged with them.